Each time a customer writes to a bakery's ordering agent, the app adds a one-turn note with the number of loaves left. A cleanup function then deletes old notes, or rebuilds them with the latest count, before the next Messages API request.

Those notes are turn-scoped system messages: `role: "system"` entries with `clear_at: "next_user_message"`, enabled on supported models by the beta header `mid-conversation-system-clear-at-2026-08-21`. After the next user message, a note is cleared and no longer renders, yet it remains part of the history. Later requests must resend it in `messages` byte-for-byte, without dropping it, editing it or changing when it clears.

On models with preserved thinking, any such edit makes every later thinking block fail the prefix check, and the request can get a 400 error. A cleared message adds no input tokens, so the cleanup function can go. A fresh count belongs in a newly appended message.